**Running destructive Office scripts without risking real data**

To try a destructive `--apply` run on macOS while leaving real Office data alone, a tester makes `Library/Containers/com.microsoft.<app>/Data/Documents/wef` folders for Excel, Word and Powerpoint inside a scratch directory `$S`, places dummy manifest files there, and points the script at that directory:

```bash
HOME=$S ./scripts/clear-addin-cache.sh --id <GUID> --apply  # destructive
```

This works because all of the macOS scripts in Anthropic's claude-for-msft-365-install plugin derive their Office paths from `$HOME`. The plugin's `verify` skill prescribes the technique as driving the scripts against a fake `$HOME`.